Inventors using a patent-search tool drop in bundles of earlier filings, typically about 300,000 tokens, and then ask several questions about each bundle. The developer knows the bundles fit Claude Haiku 5.5's 1M token context window but must still set a subscription price.

Prompts this large fall into Claude Haiku 5.5's tier for prompts over 100,000 tokens. Per million tokens, that tier charges:

- Input: $0.50
- Output: $2.50
- 5-minute cache write: $0.625
- 1-hour cache write: $1
- Cache read: $0.05

Cache writes and reads are the prompt caching prices: a write places prompt content in the cache, and a read reuses it, which matters when the same bundle is queried repeatedly. The headline $0.10 input and $0.50 output figures cover only prompts up to 100,000 tokens and would understate this tool's costs.